**Can my UI show "Stopped" the moment the interrupt request to Claude Managed Agents comes back successfully?**

That would be premature. In Claude Managed Agents (beta), the call that sends `user.interrupt` returns as soon as the events are queued, which can be before the agent has stopped.

Until the agent applies the interrupt, two signals stay unchanged. The session remains `running`, and the interrupt's `processed_at` timestamp, set when an event finishes processing, is still `null` (`None` in Python). Java and PHP name that field `processedAt`, while C# and Go name it `ProcessedAt`. You can inspect it by listing events in Python:

```python
events = client.beta.sessions.events.list(session.id)
for event in events.data:
    print(f"[{event.type}] {event.processed_at}")
```

A label such as "Stopping" is more accurate while the timestamp is empty.